**Can my current model run an agent?**

Check the exact model ID your application uses. From the 4.x generation, the supported IDs are `claude-opus-4-8`, `claude-opus-4-7`, `claude-opus-4-6`, `claude-sonnet-4-6`, `claude-opus-4-5-20251101`, and `claude-haiku-4-5-20251001`. From the 5.x generation, they are `claude-fable-5-2`, `claude-mythos-5-2`, `claude-fable-5-1`, `claude-mythos-5-1`, `claude-fable-5`, `claude-mythos-5`, `claude-opus-5-6`, `claude-opus-5-5`, `claude-opus-5`, `claude-sonnet-5-6`, `claude-sonnet-5-5`, `claude-sonnet-5`, and `claude-haiku-5-5`. One more ID, `claude-mythos-preview`, completes the set. A match with any of them means the model is supported by Claude Managed Agents, which is in beta.